**Our UI has a panel that shows Claude's reasoning. We upgraded to Claude Opus 5.6 with adaptive thinking, and the panel is blank. What did we miss?**

You most likely missed the `display` setting. Claude 4.7 and later models, a group that includes Claude Opus 5.6, send back empty thinking text by default. The text stays empty until you set `display` to `"summarized"`, so any application that shows thinking to its users has to set it when moving to these models.

Have the panel handle one more case as well. With adaptive thinking (`thinking.type` set to `"adaptive"`), Claude thinks only when the request calls for it, so some responses will have no thinking to show even after `display` is set.